**The `⋯ N code points elided ⋯` marker**

`⋯ N code points elided ⋯` marks the omitted middle of a long `description` or `input_preview` value in a permission request that Claude Code v2.1.211 or later relays to a channel's MCP server. Text up to 3,500 code points is relayed whole. A longer value arrives as its start and its end around the counted marker, so the end of a long command still reaches the approver. For `input_preview`, the limit applies to each top-level field separately, and the JSON's own structural quotes are kept. Channels are in research preview.